Kwame, an IT administrator, rolls out a script meant to vet every command Claude Code runs for his team. On the first day commands pass freely, and the terminal shows a failure notice with this line:

```text
/bin/sh: /path/to/hook.sh: No such file or directory
```

That message from the shell, naming the script's path, means the hook never ran. Kwame needs to check the script path in the hook's configuration.

Two habits prevent a repeat. The first time a policy-enforcing hook runs, watch for the `hook failed` notice. And to make Claude Code block the action when the hook can't start, add this to the hook:

```json
"onFailure": "block"
```

The `onFailure` field works on `command`, `http` and `mcp_tool` hooks. It requires Claude Code v2.1.295 or later, and v2.1.328 or later on `mcp_tool` hooks.